**Q: My support bot prompt has slots for policy docs and a customer question. For fake test docs, are a couple of sentences enough?**

A realistic value is much longer. The Claude Cookbook recipe "Generate synthetic test data for your prompt template" covers this case with a customer support chatbot template whose variables are `DOCUMENTS` and `QUESTION`. The planning text in that notebook, which uses `claude-sonnet-5-5`, treats `DOCUMENTS` as content the company or a developer supplies. It would probably come from a knowledge base, CMS, or database of policy pages, inserted by a retrieval system or a static config.

The plan calls for several hundred words, organized with headings or in Q&A format and written in a neutral, professional tone. It also asks for concrete details: timeframes, fees, conditions, and contact info. Typical topics are returns, shipping, warranty, and account or payment policies.